A security vendor building a vulnerability-triage tool on Claude wants to use the Cyber Verification Program, and its engineers ask whether their current no-retention setup gets in the way. The answer depends on which setup the workspace has.

With Enterprise Frontier Safeguards (EFS), the beta offering that gives eligible organizations Zero Data Retention (ZDR) with Claude's most capable models, the Cyber Verification Program can be used, though only on some platforms. The vendor has to confirm that the platform it runs on is among them. With Legacy ZDR, there is a prerequisite: the organization needs a data retention exemption that covers the program. An exemption counts here only if the Cyber Verification Program falls within it. The engineers identify their workspace type, then check either platform support for EFS or the scope of their exemption.